**Comparing x-insights and x-content-generator**

The X Content Intelligence plugin for Claude comes with two skills for X (Twitter): x-content-generator and x-insights. Each skill has a description in the Claude marketplace that states its purpose and lists the kinds of user requests it should be used for. The table sets the two side by side.

| | x-insights | x-content-generator |
|---|---|---|
| Stated purpose | Scrape and analyze X (Twitter) content for insights | Generate X (Twitter) content based on community insights and trends |
| Direction of work | Examines existing content on X | Produces new content for X |
| Sample requests | "scrape X", "analyze tweets", "scan my X feed", "get X insights", "what's trending on X" | "write a tweet", "create X content", "generate posts for X", "draft a thread" |

The verbs in the sample requests show the split. Requests for x-insights use words of collection and examination, such as scrape, analyze, scan and get. Requests for x-content-generator use words of authorship: write, create, generate and draft.

Both descriptions mention insights, but in different roles. For x-insights, insights are the goal of the scraping and analysis. For x-content-generator, community insights and trends are the basis on which the content is generated. A person asking "what's trending on X" is therefore making an x-insights request, while a person asking to "draft a thread" is making an x-content-generator request.